An agricultural research lab runs an AI agent, a program that works through a task over many steps, to compile field trial results. Mei, the lab's data engineer, notices that as a job stretches on, the agent carries more and more accumulated material. She wants to know which techniques hold that load down.

The material a model works from is called its context, and the Code with Claude session "Getting more out of the Claude Platform" addresses this problem by name. Its description says viewers will "learn to keep context lean for long-running agents with tool search, programmatic tool calling, and compaction." Those three platform capabilities are the ones Anthropic groups under that goal, and the stated target, long-running agents, is the kind Mei operates.

The description says the session teaches through live demos. Mei can watch the recording from the session's page on claude.com.